A volunteer named Tomasz is clearing a backlog in a Model Context Protocol (MCP) SDK repository. He finds a report from many releases ago describing odd behavior in code that has since been rewritten. Nobody can say whether the complaint still applies, and he hesitates to close it on a guess.

The issue triage labels required by the MCP SDK tier rules include a status for this case: `needs confirmation`, which means it is unclear whether the issue is still relevant. Tomasz applies that exact label name. An issue carries one status label, so he does not add `needs repro` alongside it; that label covers a different problem, where the report lacks the information needed to reproduce it. His question is about relevance, so `needs confirmation` is the match.